**I teach maths and usually want two or three curves side by side so students can compare them. I assumed Claude's Graphing Calculator plugin only handles one flat curve per picture. Is that right?**

That assumption is mistaken on both counts. The Claude marketplace listing for the Graphing Calculator plugin states that several formulas can share one graph, so your two or three curves can be drawn together. The plugin is also able to go beyond flat plots: a formula in x and y can be drawn as a surface in 3D. The condition to note is the form of the formula, since the 3D surface option is described for formulas in those two variables. The listing also says that zeros, high and low points and crossings are calculated and marked on the graph.